**Adding logging to an agent. Which response field records what happened to the reasoning blocks I replayed?**

Log `input_transformations`. In a Claude API response, it lists thinking blocks that the API dropped or let through. This is useful on models with preserved thinking, such as Claude Sonnet 5.5, because a block you send back from an earlier turn can be dropped while the request still succeeds. That happens when the current model can't read another model's blocks, when an account-bound block arrives from an unlinked account, or when `prefix_mismatch_behavior` has the API drop blocks that fail the prefix check (the test that `system`, `tools` and earlier messages are unchanged). Since none of those drops raises an error, read the field rather than relying on the status code.